**Trimming context taken up by connected servers in Claude Code**

Tool names and instructions enter Claude's context for every MCP server that is connected to Claude Code. Someone who has added servers for several external systems, but needs only one of them for the current work, is spending context on the rest. The fix is to switch off the unneeded servers, which is done by running `/mcp` and turning them off in the panel.